# Delegation at Two Levels: Claude Code and Claude Fable 5.2

Anthropic's AI agents solutions page says that Claude lets developers build agents that plan, act, and collaborate more effectively, with what the company calls superior reasoning and human-quality responses. Its material shows delegation running at two levels, from a person to a model and from a model to other agents.

The first level appears in Claude Code, Anthropic's agentic tool for coding. A developer works with Claude directly from the terminal and delegates tasks, which range from code migrations to bug fixes.

The second level appears in two customer quotations about Claude Fable 5.2, both from unnamed speakers. One customer said that the model can be thrown at new, ambiguous systems it has never seen before and will figure out how to work within them. In that customer's words, it is "almost like an incident commander that can send out faster models to get quick signals and coordinate, which removes that burden from me as an operator."

The other customer supplied numbers. Claude Fable 5.2 ran a security audit lasting 10–12 hours, during which it sent out about 170 reviewer agents. Three things came back: a write-up, fix pull requests and a policy proposal. According to this customer, the model "works until the job is actually complete instead of stopping at a plausible checkpoint," and its self-correction and honesty about gaps were impressive. The endorsement carried a condition and a scope: at high effort, the customer would choose it over what they currently run for long unattended audits and doc-heavy work.